A Python loop over a Claude Admin API list can print more than ten items even though the call asked for ten. The cause is automatic pagination: while the code iterates over organization users, invites, workspace members, or API keys, the Python SDK fetches the next page whenever it needs one. The number passed in the call is therefore a page size and not a total, and the argument that carries it is `limit`.

```python
client = anthropic.Anthropic()

for user in client.organization.users.list(limit=10):
    print(user.id)  # not restricted to 10 lines
```